Litigation Legal is a plugin listed in the Claude marketplace at claude.com/marketplace/plugins/litigation-legal. According to its listing, the plugin manages a litigation portfolio. The portfolio items it covers are matters, deadlines, holds, demands and outside counsel. The marketplace page offers the plugin through an "Add to Claude" link.